Exploring possibilities, prototyping rapidly and passing discoveries between technical and non-technical users marked the most successful teams in Anthropic's account of agentic coding inside the company. For these teams the tool was a thought partner more than a code generator. Anthropic's July 24, 2025 article drew from their stories that concentrating on the human workflows to be augmented gets the best results from Claude Code.